**Why doesn't `members.remove(rbac_group_id, user_id)` work for taking someone out of an RBAC group? The group comes first in the URL.**

The URL order and the Python argument order differ here. In the Anthropic Python SDK the signature is `client.organization.rbac_groups.members.remove(user_id, *, rbac_group_id)`. The bare `*` makes everything after it keyword-only, so `user_id` is positional and `rbac_group_id` has to be named:

```python
removed = client.organization.rbac_groups.members.remove(
    user_id,
    rbac_group_id=rbac_group_id,
)
```

The call removes that user from the RBAC (role-based access control) group by sending DELETE /v1/organizations/rbac_groups/{rbac_group_id}/members/{user_id}, and it returns a `DeletedRBACGroupMember`. The sibling methods `list` and `add` do take `rbac_group_id` first.